`ZOOM_SDK_KEY` and `ZOOM_SDK_SECRET` are the two signing credentials in the macOS Meeting SDK reference of the Zoom plugin, a Claude plugin in Anthropic's knowledge-work-plugins repository. The reference describes `ZOOM_SDK_KEY` as the SDK signing identity and `ZOOM_SDK_SECRET` as the server-side signing secret. It marks both as required. Both values are found in the same place: Zoom Marketplace -> Meeting SDK app -> App Credentials.